A team lead at a logistics company keeps hearing "it works on my laptop." Her six engineers run different tool versions, and two of them are uneasy about an AI assistant executing shell commands directly on their machines.

Running Claude Code in a development container, or dev container, addresses both complaints. A dev container is a definition of one isolated environment that every engineer on the team can run identically. Once Claude Code is installed in it, any command Claude issues executes inside the container and not on the host computer. File changes are a different matter: when Claude edits project files, the edits show up in the engineer's local repository as the work proceeds.

The isolation is substantial but not absolute, so the team should open only trusted repositories this way and keep an eye on what Claude does.